Which parent should tracing code expect when it groups calls that the API ran? In a Claude Managed Agents session with async tools (beta, `managed-agents-2026-04-01`), where the call runs settles the answer. Each such call is recorded as a child of the OpenTelemetry turn span in which it runs. Because one turn span covers a single stretch of `running`, and a turn can have several, the parent is that particular turn span. Calls that lack an event are the exception, since they have no span.